A team that puts Claude in its incident channel with Anthropic's On-Call Kit needs a written, standing on-call policy whose values are chosen by people. Mined suggestions can show up as comments, yet each policy value is set by a human, and later edits are made through a PR. The starting point has `{{...}}` placeholders, which get their values in oncall-setup Phase 2, called Interview, after the file is copied to the repo root. That starting point is `templates/ONCALL.md` in the GitHub repository anthropics/oncall-kit.